**Authentication settings on a Claude custom connector are fixed**

The authentication settings of a Claude custom connector, a remote MCP server added by URL, can't be changed once the connector is added. This covers both OAuth credentials and request headers. To alter them, or to change the connector's URL, remove the connector and add it again with the new details. Members who had signed in must then reconnect.